**When the login shows an email you didn't enter**

Wei, a backend developer, tries to authenticate Claude Code in his terminal and gets an error about his email not matching. The same morning, a product manager at his company types her work address into Claude, signs in through OneLogin, and sees "Please confirm your email" with a different address than the one she entered.

Both are symptoms of a OneLogin SSO/SCIM email mismatch, which applies to Claude Enterprise plans and Console organizations using SCIM provisioning. The "Please confirm your email" message appears when the single sign-on (SSO) callback shows a different email than the one entered at login. The Claude Code CLI shows an email mismatch error during its authentication flow. Their OneLogin admin should check whether SCIM provisioning (which creates seats) and SAML SSO (which handles logins) use different profile fields, because Claude requires an exact string match.